`print_entities` is the named entity recognition tool in the April 2024 Claude Cookbook recipe "Extracting structured JSON using Claude and tool use". Its `input_schema` requires an `entities` array whose items are objects with three required strings: `name`, `type` and `context`. In the sample run, `claude-haiku-5-5` returned entries such as `{'name': 'Google', 'type': 'ORGANIZATION', 'context': 'John works at Google in New York.'}`. The Python schema:

```python
"input_schema": {
    "type": "object",
    "properties": {
        "entities": {
            "type": "array",
            "items": {
                "type": "object",
                "properties": {
                    "name": {"type": "string", "description": "The extracted entity name."},
                    "type": {
                        "type": "string",
                        "description": "The entity type (e.g., PERSON, ORGANIZATION, LOCATION).",
                    },
                    "context": {
                        "type": "string",
                        "description": "The context in which the entity appears in the text.",
                    },
                },
                "required": ["name", "type", "context"],
            },
        }
    },
    "required": ["entities"],
},
```